**400 on agent create in Claude Managed Agents after I disabled `inline_agents` in both places. My roster has two agents. What's missing?**

Most likely the second list. In a `multiagent_20261001` block, each `inline_agents` switch, which lets agents be defined on the fly, is checked against the list beside it:

- `workflows.inline_agents` set to `{"type": "disabled"}` with no agent in `workflows.predefined_agents` is a 400.
- `subagents.inline_agents` set to `{"type": "disabled"}` with no agent in `subagents.predefined_agents` (the roster) is a 400.

Your two roster agents satisfy the `subagents` rule only, because workflows don't use the roster. Either list at least one agent in `workflows.predefined_agents`, or return `workflows.inline_agents` to its default of `{"type": "enabled"}`. The type also requires the `managed-agents-2026-04-01` beta header, and Amazon Bedrock accepts only the `coordinator` type.